**Nightly tests that leave a growing pile behind**

A flashcard app's test pipeline starts a fresh agent run every night to check deck generation. After a few months, the developer sees that every one of those runs is still stored, transcript included. He had pictured them as throwaway requests.

Sessions in Claude Managed Agents (beta) are stateful resources, and a session's transcript persists until you delete it. Keeping the pile small therefore means that the pipeline, or a person, has to delete the finished test runs' data deliberately.

The feature's retention status follows the same line. Claude Managed Agents is not eligible for zero data retention (ZDR). The one exception is self-hosted Managed Agents under Legacy ZDR.